When a user leaves an organization, the Claude Console API key that acts as that user no longer works. Archiving a service account has the matching effect on any key that acts as it. Anthropic calls the first type a personal key and the second a service account key, and describes this cutoff in its changelog.